A contractor who maintains a hotel chain's support tooling wants to know which words are tied to the Contact Center reference in the Zoom plugin for Claude. He tends to type shorthand and method names instead of full product names.

The `build-zoom-contact-center-app` skill, in the partner-built Zoom plugin of the anthropics/knowledge-work-plugins repository, declares its trigger phrases in the `triggers` list at the top of its `SKILL.md`:

```yaml
triggers:
  - "contact center sdk"
  - "zoom contact center"
  - "zcc"
  - "engagement context"
  - "engagement status"
  - "campaign sdk"
  - "scheduled callback"
  - "getengagementcontext"
  - "onengagementstatuschange"
  - "zoom contact center app"
```

The list mixes product names, the abbreviation "zcc", topics such as scheduled callbacks and engagement status, and two identifiers written in lowercase. The contractor's habitual "zcc" is on it, and so is "onengagementstatuschange".